**Summing `distinct_dropped_blocks` per cause**

`distinct_dropped_blocks` appears in the per-conversation summary of the replay probe, which replays conversations to find preserved-thinking breaks on Claude API models such as Claude Fable 5.1 and Sonnet 5.5+. A break is an edit to sent history that invalidates later `thinking` blocks. The summary also gives the pattern diagnosed at each conversation's first break. Group conversations by that pattern and add up the value: the total is the cause's turns of reasoning lost, and larger totals are fixed first. Early breaks cost more blocks, so breaking every conversation at turn 2 outranks breaking a tenth of them at turn 30.